**New to tunnels here. The archive-certificate URL has two blanks to fill in, and I have one ID starting with `tnl_` and another starting with `tcrt_`. Which goes where?**

The Archive Tunnel Certificate endpoint in the Claude API's Tunnels API has this path:

```
POST /v1/tunnels/{tunnel_id}/certificates/{certificate_id}/archive
```

Both path parameters are strings. Your `tnl_...` value is the ID of the tunnel, so it fills `tunnel_id`, the first blank. Your `tcrt_...` value is the ID of the certificate to archive, so it fills `certificate_id`, the second blank. Send the request with the required `anthropic-beta: mcp-tunnels-2026-06-22` header. The Tunnels API is in research preview and may change without a deprecation period.